**Q: I generate links that open Claude Code in VS Code with a prompt filled in. I figured a prompt of any length is fine. And separately, where did the debug lines in the output log go?**

Length is limited. Claude Code 2.1.333 changed links of this form to refuse prompts over 5,000 characters:

```
vscode://anthropic.claude-code/open
```

Keep the prompt in a generated link at 5,000 characters or fewer to stay within that limit.

The quieter log comes from the same release. The VS Code output log now shows Claude Code's debug lines after start-up only at log level Debug. To see those lines once start-up has finished, set the log level to Debug.